Priya has just joined a small consultancy as a contractor, and her first assignment is custom development work on a client's NetSuite account. She already uses Claude for coding and wonders whether an add-on exists that is aimed at this kind of work.

The Claude marketplace lists one: a plugin called NetSuite SuiteCloud, found at claude.com/marketplace/plugins/netsuite-suitecloud. Its one-line description reads, "Develop NetSuite SuiteCloud solutions with SuiteScript, SDF, and best practices." That description matches Priya's assignment, since the plugin is for building SuiteCloud solutions and names SuiteScript and SDF as tools it covers. The listing also states that the plug-in is compatible with Claude. To get started, Priya can open that marketplace page, which has an install option and a "View source" link to the plugin's source.